Switching off extra usage for an organization does not erase the configured `amount` on its `organization` spend limit. The value is retained and takes effect again when extra usage is turned back on. In the Claude API's beta spend limit object, this switched-off state is shown by `is_enabled` reading `false`. The field cannot be written, and on limits of any other kind, such as a per-user limit, it is always `true`.